**Q: Did Claude support the fifth MCP spec at launch?**

Support was in progress at that point. When Anthropic's Claude changelog announced on July 28, 2026 that the fifth spec release of the Model Context Protocol (MCP) was live, it said: "Support is rolling out across Claude products." The spec itself was live on that date, with its stateless core, versioned extensions framework and hardened authorization. Claude product support was described as a rollout under way across products, not as something already complete.